Fatima administers a mixed fleet of Mac and Windows laptops. A developer's diagnostic tool prints the Claude Code configuration on each machine, and she spots that the printout doesn't match what running agents apply. Her team has configured a helper program for policy.

The tool calls `resolveSettings()` from the TypeScript Agent SDK, an alpha function whose API may change before stabilization. It resolves effective Claude Code settings without spawning the Claude CLI. The function does read MDM (device management) sources, including macOS plist and Windows HKLM/HKCU. It doesn't execute the admin-configured `policyHelper` subprocess, and this is one way its snapshot differs from a live `query()` session.

```typescript
import { resolveSettings } from "@anthropic-ai/claude-agent-sdk";

const { sources } = await resolveSettings();
console.log(sources); // per-source raw settings, lowest to highest precedence
```

On machines with a `policyHelper`, Fatima should read the printout as a snapshot taken without running that helper.